**Q: Will the whole Text-to-SQL eval suite from claude-cookbooks run fine on ordinary rate limits?**

It may not. The README for the Promptfoo evaluation suite in the Text-to-SQL with Claude cookbook, part of Anthropic's claude-cookbooks GitHub repository, gives this warning: "Running the full eval suite may require higher than normal rate limits." Promptfoo is the tool that the cookbook's evaluation scripts use to run their test cases against Claude. The README's suggestion is to consider running only a subset of the tests in promptfoo instead of the complete suite. It does not give a figure for the rate limit that a full run would need.